To rotate a courier token, an online florist's developer first tried deleting the stored login and adding it again. A colleague asked whether a direct edit exists, and what each call sends back.

The Claude Tag API (beta, Claude Enterprise organizations only) has five endpoints for a Bundle's credentials, all under `https://api.anthropic.com/v1/organizations/claude_tag/bundles/{bundle_id}`:

| Request | Result |
| --- | --- |
| `POST /credentials` | Adds one and returns it |
| `GET /credentials` | Returns a paginated list |
| `GET /credentials/{credential_id}` | Returns one |
| `POST /credentials/{credential_id}` | Updates one and returns it |
| `DELETE /credentials/{credential_id}` | Deletes one and returns its ID in `bundle_credential_id` |

An update is a `POST` to the path that includes the credential's ID, so that is the direct edit. Code that handles a delete should read `bundle_credential_id` rather than expect the credential object that add and update return.